A game developer working in a huge repository is curious how her coding assistant can keep editing files while also hunting through thousands of others without losing its focus. For Claude Code, Anthropic's April 2026 article on multi-agent coordination gives the answer: it uses the orchestrator-subagent pattern, in which a lead agent delegates tasks to helper agents called subagents. The main agent writes code, edits files and runs commands itself. When it needs to search a large codebase or investigate independent questions, it dispatches subagents in the background, so work continues while results stream back. Each subagent operates in its own context window and returns distilled findings. This keeps the orchestrator's context focused on the primary task while exploration happens in parallel.